**Approval succeeded, but the app's own setup blocks the exchange**

A customer can approve a link correctly and still end up unconnected because your app's configuration is incomplete. In Claude Platform OAuth linked billing (beta), the code exchange needs an operator service account, an unarchived default workspace, and membership of that account in that workspace. The built-in workspace named **Default** is one example of a workspace to pick. Repair the gap in the Claude Console and resubmit the authorization code you already hold, within its 5 minutes. The error that flags this situation, without consuming the code, is `unauthorized_client`.